# Design note: why `handle_user_query` returns the context as well as the answer

In the Claude Cookbook tutorial "How to build a RAG system using Claude and MongoDB" (March 6, 2024), the Python function `handle_user_query(query, collection)` performs retrieval-augmented generation (RAG). It runs a MongoDB vector search, formats the hits into a string named `search_result`, and sends that string with the question to `claude-opus-5-5`, under a system prompt that casts the model as a venture capital tech analyst. It finishes like this:

```python
response_text = "".join(block.text for block in response.content if block.type == "text")
return response_text, search_result
```

Two values come back: the generated answer and the same compiled results that were placed in the prompt. A caller can therefore print them side by side and compare the answer with its evidence. The tutorial's sample run, for a question about the best tech stock, shows three things such a comparison reveals.

- **Which document drove the answer.** The response said it rested on the article titles and descriptions, and it cited "Top 10 Technology Stocks to Buy in 2023 According to Ray Dalio" when choosing Alibaba. That title was the first entry in the returned sources.
- **How relevant the retrieval was.** The list also held an article on hydrogen stocks. This naive system's vector search can bring in documents that relate only loosely to the question, and the returned string makes them visible.
- **How much evidence there was.** Speaking "As a venture capital tech analyst", the response weighed reasons to invest against risks such as regulatory scrutiny and competition, then warned that it was working from limited data points. The returned sources show that the context consisted of article titles, metadata and short descriptions.